**Q: I've worked in SOCs for years. What numbers did eSentire get from putting Claude on investigations?**

eSentire, a managed detection and response provider protecting critical infrastructure in 80+ countries, uses Claude to replicate the investigative processes of its elite SOC analysts. Anthropic's November 3, 2025 article "Building AI agents for startups" reported 95% accuracy, analysis time compressed from 5 hours to 7 minutes, and a 99.3% threat suppression rate. Anthropic offered eSentire as evidence for one of its broader arguments: that AI agents can provide expert-level analysis and decision-making of a kind that could otherwise take a startup months to find through hiring.